An AI that becomes an expert in a customer's own codebase, rather than one that stays a novice with that software, was the goal behind Augment Code's development tools. The position comes from Augment co-founder Scott Dietzen, who saw no value in building the novice kind. His remarks appear in Anthropic's customer case study on Augment, which uses Claude on Google Cloud.